Cowork gives you two ways to use a Claude plugin: type `/plugin-name:command` to run one of its commands, or describe the task and let Claude load the matching skill. Cowork also runs the plugin's agents, which are specialists Claude can delegate part of a task to. In Claude Code, you run a plugin's skill by typing:

```
/plugin-name:skill-name
```